Repeating the same switch-off three times hasn't emptied a status field, and a developer at a patent-search product suspects a bug. The customer, a battery maker, mentions that it had also applied to Anthropic itself and been accepted.

That second approval can explain the value. With Enterprise Frontier Safeguards (EFS) on Claude Platform, Anthropic may have approved the customer's own application in addition to the platform's eligibility mark. Removing the mark doesn't end that approval, so `programs.efs` on the user profile (`Programs.Efs` in C# and Go) can keep its value or regain it. For the battery maker, the step that ends EFS through the patent-search product is moving the traffic: its requests go through the workspace without EFS, still carrying the user profile ID. Without such an approval, a value remaining after 10 minutes calls for contacting the Anthropic account team.